Kwame wants skill adoption per department at his university's administration, but his export shows no team or person columns at all.

The Claude API's Get Skill Usage endpoint (Claude Enterprise plan, `read:analytics` key) adds those columns only on request. The fields `product`, `rbac_group_id` and `user_id` appear in a row only when the call grouped by that dimension with `group_by[]`:

```
GET /v1/organizations/analytics/skills?group_by[]=rbac_group_id
```

With this grouping, each row carries `rbac_group_id`, plus `rbac_group_name` when name resolution is available. The name is null for a deleted or unresolvable group, so Kwame should key his table on `rbac_group_id`. A user is attributed to every RBAC group they held during each covered UTC day, so the grouped rows can sum above the organization's totals.